**Q: Sonnet 5.5 is the same everywhere, so whichever computer use tool works on one platform works on all, correct?**

Not for computer use. What Claude Sonnet 5.5 accepts depends on both the tool version and the platform:

- On the Claude API and Google Cloud, it accepts only the computer toolset, `computer_toolset_20260801`. Sending the earlier `computer_20251124` tool returns a 400.
- On Amazon Bedrock, `computer_20251124` is still accepted.
- `computer_20250124` is accepted on no platform.

A Claude Sonnet 5.5 request with `computer_20251124` can therefore succeed on Amazon Bedrock and fail unchanged on the Claude API. There and on Google Cloud, declare `{"type": "computer_toolset_20260801"}`, which needs no `name`, display dimensions or beta header.